**Being ready when an app and its connectors are reviewed together**

Anthropic can turn on the beta **Continue with Claude** dialog box as soon as it approves an OAuth app submitted with connectors, and people who sign up there need your Claude sign-in button to return. The button therefore has to be visible to all visitors once the app reads **Active**. Run the test page for every connector beforehand and read every connector's status later, since app approval doesn't guarantee connector approval. Choose **Include your connectors** in the Claude Console only when you can meet that timing.